Managed Agents multiagent orchestration, which lets one Claude agent coordinate with others in a single session, is in beta on every model and requires the `managed-agents-2026-04-01` beta header. It is offered on the Claude API, Claude Platform on AWS and Claude Models on Google Cloud (Anthropic managed). Amazon Bedrock offers it in a narrower form: the `multiagent` block accepts only the `coordinator` type, and the `multiagent_20261001` type and advisor models aren't available.